A TypeScript developer who already describes data with Zod can use that same description to get schema-following JSON from the Claude API. Three pieces are involved: the Zod schema, a wrapper function from the SDK's Zod helpers, and the `parse()` method on messages. The wrapped schema goes in the `format` key of `output_config`, the request field for structured outputs. The wrapper is `zodOutputFormat()`.

```typescript
import { z } from "zod";
import { zodOutputFormat } from "@anthropic-ai/sdk/helpers/zod";

const ContactInfoSchema = z.object({
  plan_interest: z.string(),
  demo_requested: z.boolean()
});

const client = new Anthropic();

const response = await client.messages.parse({
  model: "claude-opus-5-6",
  max_tokens: 1024,
  messages: [{ role: "user", content: "John wants an Enterprise plan demo. Extract the details." }],
  output_config: { format: zodOutputFormat(ContactInfoSchema) }
});
```